Skill 8 (Integration and Synthesis) of the Bio-Research plugin's scientific-problem-selection skill lists seven key principles. Integration, Not Duplication means each skill output serves a purpose in the whole. Story Over Catalog means communicating choices, not just facts. Passion Matters holds that authentic enthusiasm is persuasive. Living Plan means the plan evolves and is revisited quarterly. Alignment means project, values and career fit together. Preparation means contingencies have been thought through. Communication means the project can be pitched clearly to anyone.